"not measured" fills a cost entry on a hillclimb results page beyond `report.html` whenever the cost could not be computed. A hillclimb is the round-by-round improvement of a Claude app against an eval, and the page lists cost columns for each variant, meaning each version of the app that was tried. Writing `$0` for an uncomputable cost is wrong and is never done.